**Streaming from or talking to a process in a Claude Code mod**

A Claude Code mod sometimes needs more than a result at exit, which is what `$.process.run` gives. To follow a long-running command's output as a stream, the mod's hook uses `$.process.spawn` from the mods API (`$`). For two-way exchange, where the mod both writes to the process and reads from it, the method is `$.process.open`, available in Claude Code v2.1.336 or later. Later calls name the process by the `token` field that `open` resolved with; `send`, `read`, `signal`, `end`, and `close` all take it.

```javascript
const opened = await $.process.open({ argv: ['cat'] })
await $.process.read({ token: opened.token })
```